After running an install command, a hobbyist building a small Kotlin tool for his chess club paused. He had set up language support for Claude Code and was looking for a switch or a start command to turn it on each time he sat down to code.

No manual activation is needed with the Kotlin LSP plugin for Claude Code. According to its marketplace listing, once the Kotlin LSP CLI is installed, the plugin activates automatically when he works with Kotlin files. The CLI is the command-line tool installed by `brew install JetBrains/utils/kotlin-lsp`, which requires Java 17+.

From then on, the plugin supplies intelligent code suggestions, error diagnostics and refactoring capabilities as he develops. His next step is simply to start working on one of his Kotlin files in Claude Code.